The consequential-action gate in the closing-checklist skill of Anthropic's claude-for-legal corporate-legal plugin applies before a "ready to close / all CPs satisfied" certification (CPs are conditions precedent) or a closing memo. Claude is told first to read `## Who's using this` in:

```
~/.claude/plugins/config/claude-for-legal/corporate-legal/CLAUDE.md
```

If the role is Non-lawyer, Claude is to ask whether an attorney has reviewed the matter and must not produce the final certification without an explicit yes. Status tracking and "what's blocking" reports do not require the gate.